**Q: We're on our third amendment. My understanding is that the history table at the back of the anthropics/healthcare protocol template tracks IRB-approved versions, and the current amendment's changes are summarized up front. Do I have that right?**

You do. Section 10.4, Protocol Amendment History, in the clinical trial protocol template from Anthropic's anthropics/healthcare repository is a table intended to capture changes of versions of the protocol approved by the Institutional Review Board (IRB), including a description of each change and its rationale. It has four columns: Version, Date, Description of Change and Brief Rationale. A separate Summary of Changes table, covering the current amendment, is located in the Protocol Title Page.